**No page content when Claude Code can't confirm a domain is safe**

Claude Code leaves a page unfetched when it can't get an answer about the domain's safety. A tool result that reads `The safety check for domain example.com is rate-limited` or `Unable to verify if domain example.com is safe to fetch` shows this case. Both messages mean the blocklist lookup at `api.anthropic.com` didn't complete. The lookup is the domain safety check that WebFetch, Claude Code's page-fetching tool, runs before requesting a URL.